**`deployments.get` compared with `deployments.list`**

`deployments.get` and `deployments.list` divide the deployment read routes unevenly on Claude Models on Google Cloud (Anthropic managed). `deployments.list` has exactly one route, `GET /v1/deployments`. `deployments.get` has three:

```
GET /v1/deployment_runs
GET /v1/deployment_runs/{deployment_run_id}
GET /v1/deployments/{deployment_id}
```

The route that enumerates deployment runs therefore sits under the `get` permission, even though it names no single run. Admin, User and Viewer each include both permissions.